**Q: So when CI tests break, the On-Call Kit example has you finish every first check before drawing a conclusion?**

It does not require all of them. The example reference `test-failures.md` in Anthropic's On-Call Kit gives four first checks to run in order, with the instruction to "stop when the timeline explains the symptom". The order is:

1. **Scope it:** establish whether one pipeline or all, and one test or many, are affected.
2. **Timeline:** find when the failure rate moved and what changed beforehand.
3. **Silent-skip check:** when tests are reported as not running, compare which tests executed.
4. **Read one failure honestly:** pull the full log of a representative failure.

The file is a worked example with fictional content that teams are expected to replace.